Running a Fastly Compute application locally is the subject of two separate skills in Fastly's Claude marketplace plugin, the Fastly Agent Toolkit. For Rust projects, local WASM-based (WebAssembly-based) execution and testing come from the tool called Viceroy. The other tool offers local Compute execution that is Go-based, and its name is Fastlike.